**Choose file** is one of three ways to provide a CA certificate in the **Add certificate** modal window of an MCP tunnel (research preview on Claude Platform). It selects a `.pem`, `.crt`, or `.cer` file. You can also drag the file onto the text area or paste the PEM block directly. The file must be 8 kB or smaller. The Claude Console takes the certificate alone: it rejects private-key material, along with any content that isn't a `BEGIN CERTIFICATE` block.